Anthropic's frontend-design skill, found in the claude-plugins-official repository, asks Claude to keep interface copy descriptive. Text should say in plain terms what something is or what it does, rather than selling it. The skill ranks clarity above wit without exception, in these words: "Being specific and legible to new users is always better than being clever."